Someone who wants to read chatbot projects, conversations and statistics held in Palmate, or to run WhatsApp templates and campaigns there, can do so from Claude. Changes can be asked for in the same place, since they go to Palmate as change requests. The plugin that offers these abilities is listed in the Claude marketplace under the name Palmate.